**Third `transcript_read_server_busy` in a row on the same transcript page. At what point do I change the request or give up?**

Leave the request as it is. For this Compliance API 429, returned by `GET /v1/compliance/apps/sessions/local/{session_id}/messages`, each retry is an identical resend: the same `page` value, or no `page` at all if the original request had none. Wait the number of seconds in the `retry-after` header, send it again, and repeat that cycle if the error comes back. Should `retry-after` be missing, use exponential backoff that starts at 1 second and doubles up to 60 seconds. The signal to escalate is recurrence across runs. When that happens, contact your Anthropic representative and include the value of the `request-id` response header.